The Lokalise case study on claude.com reported two results for the company's localization platform, which uses Claude in its AI translation engine. First, over 80% of Lokalise AI translations were ready to publish without post-editing, the manual correction of machine output, and they met human translation quality standards. Second, customers had 80% cost savings compared to traditional translation methods, driven by a reduced need for manual review.